**Allowing anyone to publish Claude skills to the organization**

When Publishing is set to Open and Skills, User-created skills and Skill sharing are all On, a Claude user can write a personal skill, give it to a colleague or release it org-wide. Plugins that users made can be shared the same ways. Admins watch which skills are adopted and used and curate the plugins, while department champions review skills every quarter. This combination of Organization settings and oversight is the governance posture called "Fully open".